An administrator is about to give a whole team Claude Code running on Microsoft Foundry. One step belongs ahead of that rollout: fixing which model versions the team will use, so that aliases like `opus` and `sonnet` do not fall back on Claude Code's built-in Foundry default, which the account may not have yet. The administrator sets each model variable, for example `ANTHROPIC_DEFAULT_SONNET_MODEL`, to a deployment name. This step is called pinning model versions.